**Q: If a speedup doesn't raise my Claude API bill, that makes it risk-free and I can skip the quality run, right?**

No. In Claude API latency work, the phrase "adds no cost" is a statement about dollars only. It tells you nothing about whether the answers stay the same. A change can leave the invoice untouched and still need checking, because no latency change is considered free, safe or unable to change answers until your project's eval, the test of answer quality, confirms it.

The `/claude-api latency-optimize` workflow in the claude-api skill applies this to caching, streaming and limits as well. Run the eval on the change, and measure the wait on your own workload, before calling it a win.